A web developer at an online bookstore reports purchases to TikTok from both the shopper's browser and the store's server. The two counts disagree, and he suspects some orders are recorded twice. Marketing also doubts that sales are being credited to the right ads.

His problem matches `tiktok-ads-conversion-qa`, a skill in TikTok Ads Optimizer - Automations.app, which is a plugin listed in the Claude marketplace. The listing says the skill diagnoses browser/server conversion events, deduplication, attribution and Pixel/Events API discrepancies.

Each of his concerns falls under one of those headings. Double-counted orders are a deduplication question, credit for sales is an attribution question, and the mismatched totals concern browser and server events. The skill is diagnostic and is among the plugin's 11 read-only agent skills. "Add to Claude" on the plugin's marketplace page is how he gets it.